**How one partner's habits became a firm's program**

An operations director at a large firm wondered whether company-wide AI training has to start at headquarters, or whether it can grow out of one person's practice. Anthropic's customer Q&A with PwC describes the second route. Ussama Baggili, a PwC partner who leads the firm's legacy and mainframe modernization practice, built systemized workflows in Claude Code. Those workflows spread beyond his own team and became a firm-wide training initiative. At the time of the Q&A, Anthropic reported that a 30,000-person training rollout was underway across PwC. The order of events is what the director was after: a partner's working methods came first, and the large program grew from them.